**`api_keys` entries in the effective settings response**

`api_keys` lists the Compliance API keys configured for the organization hierarchy in the response to `GET /v1/compliance/organizations/{organization_id}/settings`, an endpoint of Anthropic's Compliance API. Entries are ordered by creation time, ascending. Each one has eight fields: `id`, `created_at`, `created_by_id`, `is_active`, `name`, `scopes` (an array of strings), `expires_at` and `type`. Key secret values are never included.

```json
{
  "id": "id",
  "created_at": "2019-12-27T18:11:19.117Z",
  "created_by_id": "created_by_id",
  "is_active": true,
  "name": "name",
  "scopes": [
    "string"
  ],
  "expires_at": "2019-12-27T18:11:19.117Z",
  "type": "compliance_api_key"
}
```